To hide startup delay, the developer of a spreadsheet-cleanup tool sends the agent a throwaway "warm up" instruction as soon as a user opens the upload screen. The hope is that the workspace will be ready by the time a real file arrives.

That dummy message is unnecessary in Claude Managed Agents (beta). A session is an agent instance within an environment, and the environment's sandbox starts provisioning as soon as the session is created, even when the request has no `initial_events`. The first tool call therefore does not wait on it.

```python
session = client.beta.sessions.create(
    agent=agent.id,
    environment_id=environment.id,
)
```

The tool can run this Python call when the screen opens. It registers the session and begins provisioning but starts no agent work. The cleanup itself begins later, once the app sends a `user.message` event describing the task.